Priya built a small booking app for her yoga studio over a few weekends, and it runs fine on her laptop. Now she wants it online on Amazon Web Services, but she does not know which AWS services fit the app or what they would cost.

The Deploy on AWS plugin, listed in the Claude plugin marketplace, addresses this gap. It deploys applications to AWS and provides three things along the way: architecture recommendations, cost estimates, and Infrastructure as Code (IaC) deployment. Infrastructure as Code means that the cloud resources are described in files, and the deployment is carried out from those files. For Priya, the plugin covers the choice of services, the expected bill, and the deployment itself. She needs the AWS CLI set up with configured credentials, and she can start with a prompt such as "deploy to AWS".